Platform clients in the Claude SDKs handle a resource that their platform doesn't serve in one of two ways. Either the resource is left off the client's type, or it fails with an error that says the platform doesn't serve it. The CLAUDE.md file of anthropics/anthropic-sdk-typescript lists this among the shared SDK rules; that repository keeps its platform clients in `packages/{aws,bedrock,foundry,google-cloud,vertex}-sdk`.